**When peers report on different schedules**

Suppose a competitor has published Q4 2025 results while the company being previewed has reached only Q3 2025. The competitor's Last Twelve Months (LTM) earnings per share should still count Q4 2025, because every company's LTM P/E rests on its own four latest reported quarters in `peer-eps.csv` rather than a common calendar window. Which quarters were used must be noted in the report's appendix for each ratio. The S&P Global plugin's `earnings-preview-single` skill, in the anthropics/financial-services repository, calls this the P/E Currency Rule.